**Q: I changed Web fetch from Blocked back to Default in Claude Desktop, but my open Code session still won't fetch. Is that a bug?**

It's probably expected. In Claude Desktop on third-party (3P), the timing of a change to your Web Search or Web Fetch setting depends on where you're working. In an open Code session, a stricter setting applies right away. A looser one, like yours, waits while work still runs in the session, such as a command in the background. Before Claude Desktop 20.10192.0, a looser setting waits until the session next starts.

The Claude tab behaves differently: in an open chat or task, a changed setting applies from your next message.